# Code review: a cleanup job on Anthropic Ruby SDK 2.24.0

The pull request upgrades an internal job to 2.24.0. Here `deleted_skill` and `deleted_batch` are delete responses, and `event` is a webhook event about a session.

```ruby
log "removed skill #{deleted_skill.id}"
log "removed batch #{deleted_batch.id}"
track event.data.id
```

**Comment on lines 1 and 2.** `id` on these delete responses was deprecated in 2.21.0 (2026-12-14), which added fields named after the resource: `skill_id`, `message_batch_id`, `telemetry_destination_id` and similar. The pattern spread to Claude Tag delete responses in 2.23.0 (2026-12-18) and to more delete responses in 2.24.0 (2026-12-21), so please check the job's other delete calls.

**Comment on line 3.** Webhooks changed the same way. Version 2.21.0 put named resource IDs such as `session_id` into event data and deprecated `data.id`.

Suggested version:

```ruby
log "removed skill #{deleted_skill.skill_id}"
log "removed batch #{deleted_batch.message_batch_id}"
track event.data.session_id
```

**Comment on the description.** It proposes a follow-up that deletes unused Admin API keys. That plan rests on 2.21.0, which added reading, updating, deleting and listing Admin API keys. Version 2.24.0 removed the endpoint that deletes them, so the follow-up cannot be built on this version. The other 2.21.0 additions still help with finding keys: the API key list can be filtered by type and principal, and `key_type` was added alongside those filters.